**Requirements specification: single-customer agent runtime**

*Scope.* A runtime that hosts agents built on the Anthropic SDK, Claude Code or the Claude Agent SDK, each working for one customer under Linked billing (Claude Platform OAuth, a Beta Service). All three clients can read the customer's OAuth access token from a configuration profile.

**R1. Provisioning.** The runtime adds a `user_oauth` profile, writes the access token to its credentials file, points the client at the profile, and removes every other credential.

**R2. Profile contents.** The profile has no `client_id`. *Rationale:* when one is present, the SDK looks for a refresh token in the file and refreshes on its own, and a sandbox is never given a refresh token.

**R3. Profile selection.** `ANTHROPIC_CONFIG_DIR` holds the path of the configuration directory, and `ANTHROPIC_PROFILE` is `customer`.

**R4. Competing credentials.** None may remain, including `ANTHROPIC_API_KEY`, `ANTHROPIC_AUTH_TOKEN`, and Claude Code's `CLAUDE_CODE_OAUTH_TOKEN` variable and `apiKeyHelper` setting. *Rationale:* each can take precedence over the profile.

**R5. Customer mapping.** The back end derives the customer from the sandbox's own identity, for example its pod identity. No value sent by the sandbox is used for this decision.

**R6. Identity sources.** The sandbox has no mounted identity token and cannot reach a cloud metadata server. *Rationale:* this keeps it from obtaining a JWT that matches the app's client authentication or a federation rule. Code holding such a JWT could authenticate as the app or as one of its service accounts.